After a parent council meeting, Samuel, a school administrator, notices that the saved record has a vague title and a summary that needs reworking. He wants to know whether Claude can change meeting records or is limited to answering questions about them.

He uses Granola, an AI notepad for meetings, and its plugin in the Claude Marketplace lists tools for creating and editing notes, including:

- `create_meeting_note_from_transcript`
- `generate_summary`
- `list_templates`
- `update_private_notes`
- `update_meeting_title`
- `update_summary`

By name, `update_meeting_title` fits his title problem, while `update_summary` and `generate_summary` fit the summary. The remaining three concern making a meeting note from a transcript, listing templates and updating private notes. Through the Granola plugin, Claude only sees notes that Samuel can already access in Granola, and transcripts need a Business or Enterprise plan.